**Q: We use memory stores with Claude Managed Agents on Claude Models on Google Cloud (Anthropic managed). I read that memory stores survive a move to a self-hosted sandbox, so we're fine?**

Not on your platform. On Claude Models on Google Cloud (Anthropic managed), and equally on Claude Platform on AWS, only sessions in a cloud environment can use memory stores. A cloud environment is one where Anthropic runs the sandbox. Switch to a self-hosted sandbox on your own infrastructure there, and your memory stores don't carry over.

What you read is the general behavior of Claude Managed Agents (beta): memory stores carry over, and the self-hosted worker downloads them to `/mnt/memory/` and syncs them. These two platforms are the exception, so sessions that need memory stores must stay in a cloud environment.